Priya runs operations for a freight company and keeps a spreadsheet of how much each dispatcher spends on Claude, emailing anyone who goes over the monthly amount she has in mind. Her company is on a Claude Enterprise plan with usage-based billing, so a group spend limit can do this job. It sets a per-user monthly limit for the members of a group.

To set one for the dispatchers' group:

1. Go to Organization settings > Usage.
2. Under Spend limits, select the "By group/tier" tab.
3. Click "+."
4. Select the group and add a custom limit.
5. Click "Add spend limit."

The limit is per user, so it applies to each dispatcher separately. Group spend limits are relevant only to usage-based billing organizations, and any individual limit that a member has overrides the group's.